IT teams and admins who want to handle Claude Tag's Slack configuration through code gained a way to do so on October 23, 2026. On that date Anthropic announced a set of beta endpoints for Claude Enterprise under the headline "Claude Tag API is now available to manage Slack settings from code." The release is called the Claude Tag API.